Fatima extracts invoice details into a fixed data shape for an accounting team. Some runs gave up after repeated attempts, and she reran them by hand to guess which field was at fault. Her pipeline uses the Claude Agent SDK for TypeScript, and those runs end with an `error_max_structured_output_retries` result. Version 0.3.260 changed that result to append the last error from the StructuredOutput tool, the tool through which the structured answer is delivered. The same release made validation errors name the offending key, the allowed values, and the actual length or count. On 0.3.260 or later, Fatima logs the full text of each `error_max_structured_output_retries` result and reads from it which key failed and why, then adjusts her prompt or her schema.